**What steps does the cookbook's `add-registry` command have Claude follow?**

Three, in order. In the Claude Cookbooks repository (anthropics/claude-cookbooks), the instructions in `.claude/commands/add-registry.md` start with reading the notebook at the specified path so that Claude understands its content. Second comes a check that the notebook's author exists in `authors.yaml`, the file that holds author details. The third step is generating the entry for `registry.yaml`, the file where notebooks are listed. The order matters for at least one field, since the entry's `authors` value uses the GitHub username gathered during the author check in step two.